**Why Google Cloud refuses the grant**

A developer at a podcast-transcription startup runs a setup command against his Google Cloud project, and Google Cloud rejects it with “do not belong to a permitted customer”. A teammate trying another project reads “not in permitted organization” and assumes that it's a separate problem.

The two wordings are the same error. The command comes from linking a Google Cloud project in Claude Platform's Verification Portal, and it grants a role to Anthropic's verifier service account. The obstacle is a domain-restricted sharing policy, which permits IAM grants only to members of the startup's own Google Cloud organization.

The Google Cloud organization admins need to let the project make that grant, and the developer then reruns the command. A change to this policy can take up to 15 minutes to apply, so a rerun right after the change may still fail.